`Get`, `Update` and `Delete` on the beta service `client.Beta.Organization.ExternalStorage` of the Anthropic Go SDK all target /v1/organizations/external_storage/{external_storage_id}. They use the HTTP methods GET, POST and DELETE respectively. Each takes a context, an `externalStorageID` string and a params struct of its own type. `Get` and `Update` return `*anthropic.BetaExternalStorage`, but `Delete` returns a different type, `*anthropic.BetaDeletedExternalStorage`.

```go
client.Beta.Organization.ExternalStorage.Get(ctx context.Context, externalStorageID string, query anthropic.BetaOrganizationExternalStorageGetParams) (*anthropic.BetaExternalStorage, error)
client.Beta.Organization.ExternalStorage.Update(ctx context.Context, externalStorageID string, params anthropic.BetaOrganizationExternalStorageUpdateParams) (*anthropic.BetaExternalStorage, error)
client.Beta.Organization.ExternalStorage.Delete(ctx context.Context, externalStorageID string, body anthropic.BetaOrganizationExternalStorageDeleteParams) (*anthropic.BetaDeletedExternalStorage, error)
```